**Worked example: planning and riding a train with RailCore**

Meera is planning a journey on Indian Railways and uses RailCore, a connector from the Claude marketplace, to answer her questions in one Claude conversation.

*Before choosing a date.* She asks which stations are near the town she is visiting, then which trains run between her home station and one of them on the day she has in mind. She also asks how busy trains look around that date, which RailCore can report.

*After picking a train.* She requests its timetable and its food halts so she can plan meals along the route.

*On the morning of travel.* Meera asks where the train is right now. The answer carries a last-updated time, as every RailCore answer does, and she allows for the fact that live positions can lag by a few minutes. At the station she could also ask which trains are due to leave in the next few hours.

*On the platform.* She asks where her coach stops. RailCore can also say where the accessible coaches are.

The RailCore listing names these tools for trains, stations and schedules: `find_train`, `find_station`, `find_trains_between`, `stations_near`, `get_live_train_status`, `get_station_board`, `get_train_schedule`, `get_coach_position`, `food_at_halts`, `accessibility_help` and `rush_signal`.